# Decision Guide: Where an Organization Fits in Claude's Enterprise-Managed Auth

Enterprise-managed auth provisions Claude's Model Context Protocol (MCP) connectors through an identity provider (IdP). It spans three groups: identity providers that govern access, MCP providers that support the standard, and Claude customers that deploy managed connections across their teams. The next step depends on the group.

**If the organization is a Claude customer,** availability is the first thing to check. The feature launched on June 18, 2026 as a beta for the Claude Team and Enterprise plans, with an application required. Anthropic's update of August 24, 2026 said it had become generally available.

**If the customer relies on a specific tool,** the August 24, 2026 list applies. Datadog, Notion, and Slack were newly supported, joining Asana, Atlassian, Canva, Figma, Granola, Linear, and Supabase. Exa, Miro, and Zoom were described as coming soon on that date.

**If the customer's own teams build custom connectors,** those connectors can support the feature too. Claude's enterprise-managed auth is the first implementation of the Enterprise-Managed Authorization extension to MCP. Because that is an open standard, any connector can adopt it, and Anthropic says all of them work the same way for every Claude customer.

**If the organization is an identity provider or an MCP provider,** it can add support by implementing the open extension to the MCP authorization spec. That path is open to any provider of either kind.